**Edits made downstream of your code**

Your harness may append to history faithfully and still see earlier reasoning rejected by a Claude model with preserved thinking, such as Claude Fable 5.2. The check compares the system prompt, tools and messages that the Claude API is actually sent, and any of them can be changed in transit once your code has finished building the request. A recording taken before that change would not show it. If traffic passes through a gateway, proxy or model router, place the diagnostic capture on its outbound side.